A software-procurement agent on `claude-haiku-5-5` compares a vendor's docs with its price list. Its author copied a habit from UI code: send only what changed, and flag every visible tab as active.

Neither habit fits the browser use tool (`browser_toolset_20260801`). The application reports tabs in a `browser_state` block, whose `tabs` array is the complete inventory of tabs open after the call, never a delta. Unchanged tabs are listed again. The array may be empty, but once it holds any entries, exactly one of them carries `"active": true`.

```json
{
  "type": "browser_state",
  "tabs": [
    {
      "tab_id": "tab-1",
      "title": "Documentation",
      "url": "https://example.com/docs",
      "active": true
    },
    { "tab_id": "tab-2", "title": "Pricing", "url": "https://example.com/pricing" }
  ]
}
```

Here the docs tab is the active one, and the pricing tab simply leaves the flag off.